`format_prompt_template_for_synth_evals(prompt_template, examples=None)` is a Python function in the Claude Cookbook notebook "Generate synthetic test data for your prompt template", published August 16, 2024. It takes a prompt template, meaning a prompt with double-brace placeholders such as `{{QUESTION}}`, and wraps it in a meta-prompt, which is a prompt about that prompt. The meta-prompt asks Claude to construct a test case containing a full, complete value for each of the template's variables. The function only returns a string and makes no Claude API call itself.

```python
def format_prompt_template_for_synth_evals(prompt_template, examples=None):
    """Format a prompt template for synthetic evaluations."""
```